**Where a Skill runs on the Claude API**

Running a script in a terminal needs an environment to run in. When a Skill (a packaged procedure for Claude) is used through the Claude API, that environment is a container, and every request that uses a Skill has to enable the tool that supplies it. An Anthropic Python SDK call to `client.messages.create` does so with this argument:

```python
tools=[
    {
        "type": "code_execution_20250825",
        "name": "code_execution",
    }
]
```

The tool enabled here, which is mandatory for Skills on the API, is the code execution tool.